`file` is the only value that `--type` can take on `ant beta:sessions:resources add`, a beta command of the `ant` CLI for the Claude API. Version 2 of the CLI, which uses API version `2026-10-21`, therefore makes the flag optional and sends `file` automatically. Commands that were written with an explicit `--type file` continue to run, so nothing has to be changed.